**A colleague's name is greyed out**

Elena, Primary Owner of a Claude Enterprise organization at an architecture practice, is trying to let a studio lead run usage reports for his team. She types his name and finds it, but the entry is greyed out.

Elena is on the **Manage access** screen of smart reports, where people are added as delegates who can report on assigned groups, departments, or cost centers. Delegates must be on the **Custom roles** access level, which is set per member. Anyone who isn't appears greyed out with the label **Not on Custom roles**.

To fix it, Elena goes to **Organization settings > Members** and changes the studio lead's access level to **Custom roles**. She then closes and reopens **Manage access**, adds him under **Add people**, and chooses what he can report on.